`io.modelcontextprotocol/clientCapabilities` is the `_meta` key under which an MCP client sends its per-request capabilities. To declare support for the Beta MCP Events extension, the client lists the extension's identifier under `extensions` with an empty object:

```jsonc
{
  "params": {
    // Other fields...
    "_meta": {
      "io.modelcontextprotocol/clientCapabilities": {
        "extensions": {
          "io.modelcontextprotocol/events": {},
        },
      },
    },
  },
}
```

Declaring support doesn't make every server a valid target. The client must not send `events/*` requests to a server that hasn't advertised the extension.